**Hooks in Claude Code**

Hooks run something of yours at fixed points in Claude's loop inside Claude Code: before or after a tool call, when Claude tries to stop, when a session starts, and at other such points. What a hook runs can take one of these forms:

* A shell command, which is the usual case
* A POST to an HTTP endpoint
* A tool call on one of your MCP servers
* A `prompt` or `agent` hook, which lets a model decide